# Questions and answers on inputs and allowed tools in Claude Code Action examples

These answers concern two example workflows in the Claude Code Action solutions guide, `docs/solutions.md` in `anthropics/claude-code-action`: one triages newly opened issues, and one performs security reviews of pull requests. In both, the `--allowedTools` flag inside `claude_args` names the tools that Claude is allowed.

**Why does the triage prompt leave out the issue's text?**
Whoever is able to open an issue controls its title and body. The prompt therefore carries just `REPO` and `ISSUE NUMBER`, the second filled from `${{ github.event.issue.number }}`, and Claude reads the issue on its own.

**Which tools does triage allow?**
It allows two repository scripts:

```yaml
claude_args: |
  --allowedTools "Bash(./scripts/gh.sh:*),Bash(./scripts/edit-issue-labels.sh:*)"
```

**Where do those scripts come from?**
Your repository has to contain `scripts/gh.sh` and `scripts/edit-issue-labels.sh`. For examples, look in the `scripts/` directory of the claude-code-action repository.

**How does the label script know which issue to change?**
The issue number is picked up automatically from the workflow event, so the command in the prompt names only labels: `./scripts/edit-issue-labels.sh --add-label "label1" --add-label "label2"`.

**Which tools does the security review allow?**
Its list has three entries: `mcp__github_inline_comment__create_inline_comment` for inline comments, `Bash(gh pr comment:*)` for PR comments, and `Bash(gh pr diff:*)`.

**What is the security review told to post?**
The prompt asks Claude for detailed findings with recommendations, and for a severity rating chosen from CRITICAL, HIGH, MEDIUM, LOW and NONE.